The CLA Assistant bot handles CLA signing in the anthropics/claude-for-financial-advisors repository. The first time a contributor opens a pull request, the bot comments with a link to the agreement in CLA.md and asks for confirmation. The contributor replies with this exact sentence:

```
I have read the CLA Document and I hereby sign the CLA
```

After that reply the check passes. Signing is needed only once.